A staff engineer at a logistics company notices that nearly everyone around her works with AI, yet the best prompts and hard-won fixes sit in each person's private conversations. She wonders whether wide adoption solves this or whether other companies hit the same wall.

Mercari hit it, according to the description of Yu Nakai's session at Code w/ Claude 2026. The description says that 100% of Mercari's employees use AI and that 70% of production code is AI-involved. Even at that level, it says, "expertise had become trapped in individual chat logs." Full adoption and trapped knowledge existed at the same company. The description presents this as the starting point for Nakai's account of how Mercari built Agent-Spec Driven Development (ASDD) and an Agent Harness.